Suppose a token arrives at a gateway claiming to be from Claude Tag's Federated agent access, with `alg` set to `none` or to some other algorithm the JWT library happens to support. The verifier should reject it. Genuine Claude Tag identity tokens, which name the organization and the agent making a request, are signed one way only, so the list of accepted algorithms has a single entry: ES256.